`/brand-voice:generate-guidelines`, from Tribe AI's Brand Voice plugin for Claude Cowork, ends by saving the brand guidelines it has generated. The destination is this file, located inside the user's working folder (the folder selected for the session):

```
.claude/brand-voice-guidelines.md
```

If a file already exists at that location, the command tells Claude to archive it first and then save the new guidelines.